**Q: "MCP host" means the machine where my server is deployed, right?**

That's a natural guess from web hosting, but it's not what the term means here. In the Model Context Protocol (MCP), the MCP host is the AI application that coordinates and manages one or multiple MCP clients. Claude Code, Claude Desktop and Visual Studio Code are examples of MCP hosts.

The host establishes connections to MCP servers, the programs that provide context, by creating one MCP client for each server. When Visual Studio Code connects to the Sentry MCP server, Visual Studio Code is the host, even though the server itself runs on the Sentry platform.